**Ten models that can change effort and keep the cache**

A top-level `effort` change always costs a Claude API conversation its messages cache. Ten models offer a way around that: Claude Opus 5, Claude Opus 5.5, Claude Opus 5.6, Claude Sonnet 5.5, Claude Sonnet 5.6, Claude Fable 5.1, Claude Fable 5.2, Claude Mythos 5.1, Claude Mythos 5.2 and Claude Haiku 5.5 (thinking on only). With the beta `mid-conversation-output-config-2026-07-01`, put the new value after the cached prefix in `messages[]`, using an empty-content system message with `output_config`:

```json
{"role": "system", "content": [], "output_config": {"effort": ...}}
```